`execution_metrics` and `timing` are two fields of `grading.json`, the grader agent's output in the skill-creator plugin from Anthropic's anthropics/claude-plugins-official repository. `execution_metrics` covers tool usage and output size and comes from the executor's `metrics.json`. `timing` covers wall clock timing, comes from `timing.json`, and has three fields, shown here with the schema's example values:

```json
"timing": {
  "executor_duration_seconds": 165.0,
  "grader_duration_seconds": 26.0,
  "total_duration_seconds": 191.0
}
```